A film studio wants only its scheduling agent to edit call sheets in a production-planning app. The app's vendor currently admits any agent token that comes from the studio's organization.

In Claude Managed Agents, a workload authorization grant (beta, available by request) is a JWT naming an agent and its organization. If the authorization server checks only `iss`, the customer's issuer URL, every agent in that organization can get access. The vendor should give the studio a way to decide what its agents may do: one policy for all of them, or access narrowed by `workspace` or `agent_id`. The server then applies that policy to the caller on each grant.

For identifying an agent, the key is `iss` and `sub` combined. The `nickname` claim must not be used for authorization.